**Files that remain after a Code tab session is gone**

Uncommitted changes, a lock, or a failed removal are examples of what can keep a session's files on disk after Claude Desktop deletes that session from the Code tab. An administrator wiping local Claude Code data should not assume that a deleted session left nothing. The leftover is the session's worktree, typically located under `<project-root>/.claude/worktrees/` or in the folder named by **Worktree location**.